**Changing which AWS endpoints Claude Tag can call with a role**

To add or drop an AWS host after an IAM role is already connected to Claude Tag, go to the **Claude's connectors** tab, find the connection's row, and open **Edit connection** from there. Whatever you enter must be a host with the `.amazonaws.com` ending. These hostnames are shared by all AWS accounts, which is a reason to think through each one before listing it. The list you are editing is the one first filled in under **Allowed AWS hosts** when the role was connected.